A florist has just seen her payroll staged and her reminders sent. Supplier invoices are piling up on the counter, and she asks what to tackle next.

In Anthropic's Small Business plugin, the plan-payroll skill names the natural next step as "pay the bills." The `/pay-the-bills` command handles the vendor side with the same cash picture on screen. Two other options are nearby: `cash-flow-snapshot`, reached by asking for a "cash forecast," lets her watch the position as the reminders convert, and `/close-month` applies when the period wraps.

The skill limits how Claude presents these. It may offer at most three follow-ups, and it skips any offer the owner already declined in the session. If the florist turned down closing the month earlier in the conversation, that suggestion is not repeated.